**I've paginated plenty of APIs. Anything specific to watch for when paging through Zoom users?**

Watch how your page size relates to plan limits. The user management doc in the rest-api skill of the partner-built Zoom plugin, found in Anthropic's knowledge-work-plugins repository, lists "Page size vs plan limits" first among its pitfalls for managing Zoom users through the REST API. Page size is the number of users returned in one batch of a paginated list. The doc gives no figures for either the page size or the plan limits. The pitfall bears on listing users with pagination, which is one of the four common tasks that the doc covers.